**We already send `metadata.user_id` on Claude API calls. Do user profiles add anything?**

I assumed that field keeps each customer's behavior separate from our account.

**Answer:** Don't rely on it for that. `metadata.user_id` is free text. Without user profiles, all of your end customers' requests arrive under your organization, and that field is the most there is to tell them apart. Anthropic runs automated safety classifiers over API traffic, so in this setup a single end customer can trigger an enforcement action that applies to your entire organization.

A user profile is a record you create on Claude Platform for each end customer, and you send its ID on that customer's requests. With a profile per customer, a restriction or ban can apply to one profile instead of the organization.